**Q: We set up Claude for Manufacturing a while ago and our shift pattern has since changed. If I run onboarding again, will it reset everything else?**

A: It should not. When shift patterns change, connectors come online or sites are added, re-running the `onboarding` skill touches only what changed. Claude is told to show the current configuration against the proposed one side by side, change only what you confirm, never overwrite silently and never wipe unrelated configuration. Additional documents get the same narrow treatment. Saying "Here's more" re-runs Step 2, the bulk document drop, over the new files only, and then the steps those files route to, each one presented as "confirm or correct".